**Q: I've always set accounts payable accruals to reverse automatically the next month. Does the journal-entry-prep skill in Anthropic's finance plugin agree with that?**

Yes. For accounts payable accruals, which record goods or services received but not yet invoiced at period end, the journal-entry-prep skill advises reversing in the following period and recommends auto-reversal. The skill, part of the Finance & Accounting plugin in anthropics/knowledge-work-plugins, adds three more considerations. The estimation methodology should stay consistent from one period to the next. The basis for each estimate should be documented, whether that is a purchase order (PO) amount, contract terms or a historical run-rate. Finally, actual amounts should be tracked against the accrual so that future estimates can be refined.